Nine tools give Claude its access to phone-calling agents on the Bolna voice AI platform. Three are named with a `list_` prefix: `list_agents`, `list_agent_executions` and `list_batches`. Another three start with `get_`: `get_agent`, `get_execution` and `get_user_info`. The last three are `create_agent`, `update_agent` and `delete_agent`. This is the full tool list of the bolna connector on the Claude marketplace.